**I'm pretty new to making music, and I keep jumping between Claude and other windows to hunt for sounds. Is there a way to look for samples from inside Claude?**

There is, through the Splice connector, which links Claude to Splice. It lets you search Splice's catalog of royalty-free samples without leaving Claude, so the search happens where you are already working. Anthropic's Claude changelog announced it among the new connectors for creative tools, a list that also includes Ableton and Resolume Arena and Wire. Each of those connectors does something that depends on its tool, and for Splice that function is searching the sample catalog.